Why are certain cell types missing from certain tissues? Why do some enzymes with no catalytic activity persist through evolution? Questions like these look for research ideas in what does not exist or does not happen, treating an absence as potentially just as informative as a presence. Anthropic's Bio-Research plugin turns this habit into a prompt in its scientific-problem-selection skill, which offers scientists seven idea-generating "intuition pumps." The seventh is called "Dogs That Don't Bark."